**Keeping a credit token valid when hand-writing a fast mode retry**

A credit token survives one kind of speed change on a retry you write yourself for the Claude API. Going from a refused fast mode request to a standard-speed retry is safe, and you do it by removing the `speed` field. Adding that field to the retry invalidates the token. Carrying `speed` over unchanged is appropriate only if fast mode is available to you on the fallback model and any required beta is sent.